Removing a Smart Reports template is permanent, but it does not remove the reports (aggregate analyses of Claude usage) that were already started from that template; those stay. When an organization admin makes such a deletion, the Compliance API lists it at `GET /v1/compliance/activities`, with the template's ID in `template_id`. The activity type to look for is `claude_insights_report_template_deleted`.